**Will a webhook tell me when a failed storage bucket is healthy again?**

*Our on-call tooling opens an incident on failure, and I'd like it to close automatically too. This is for the bucket we use as customer-owned storage on Claude Platform.*

Yes, there's an event for each direction. Two event types were added to organization webhooks, which were in beta, on November 23, 2026:

- `external_storage.failed` is sent when a bucket you use as customer-owned storage fails Anthropic's daily check.
- `external_storage.recovered` is sent when the bucket passes the check again.

Open the incident on the first and close it on the second. Since the check is daily, these events report its result and aren't a real-time health signal.